Three costs pile up when a Claude API call does not accomplish its task: the tokens of the unsuccessful attempt, the tokens of the retry, and any downstream consequences of the failure. None of them shows in a per-token price comparison. They explain how switching to a cheaper Claude model can raise total spend, and they are the reason model choice is judged by cost per completed task.